**Q: Within plugin for Claude: which tools deal with processes?**

Nine of the tools in the Within plugin's Claude marketplace listing concern an organization's processes. Going by their names, they sort into a few clusters:

- Search and details: `search_processes`, `get_process_details` and `query_process_details`
- Hierarchy: `get_process_hierarchy`, `query_process_hierarchy` and `get_hierarchy_node_details`
- Observations: `get_process_observations` and `get_observation_citation`
- Changes: `get_recent_process_changes`

Process details and the process hierarchy each appear twice, once with a `get_` prefix and once with a `query_` prefix. Within is a plugin that connects an AI assistant to a Within workspace so that users can query their organization's processes, and these nine tools are part of the 21 that it lists.